How many tools in one request can be marked `strict: true`? On Claude 5.5 and earlier models the answer is 20, and on Claude Sonnet 5.6 it is 256. The newer model also has no cap to meet on optional parameters or union-type parameters in a schema. These ceilings are called the complexity limits. Their increase doesn't remove the remaining JSON Schema limitations, which a structured output or strict tool schema must still respect on Claude Sonnet 5.6.